# Decision guide: five-minute or one-hour prompt cache TTL in Claude Code

A cached prefix is the unchanged beginning of a Claude Code request that the API can reuse instead of reprocessing. It does not last indefinitely. The time to live (TTL) sets how long a gap between requests the cache survives, and the API offers two values.

| TTL | Survives | Cache write rate |
| - | - | - |
| Five minutes | Short pauses | Lower |
| One hour | Longer breaks | Higher |

**How the timer behaves.** Only inactivity expires a prefix. Any request that hits the cache resets the countdown, so continuous work keeps it warm under either TTL. Once a gap outlasts the TTL, the next request recomputes the full input and builds the cache again, which can make your first turn back noticeably slower.

**Favor one hour if** you leave sessions idle and return to them. You avoid the reprocessing that an expired prefix would cost. Cache lifetime also matters when you resume a session: the first request reads from the cache only the part of its prefix that is both unchanged and still within the lifetime.

**Favor five minutes if** you work in short bursts that never idle past five minutes. In that pattern the one-hour TTL costs more, since you pay the higher write rate for extra lifetime that goes unused.

**Setting it.** For the main conversation, use the `promptCacheTtl` setting or the `CLAUDE_CODE_PROMPT_CACHE_TTL` environment variable with the value `5m` or `1h`; Claude Code ignores other values. Both controls require Claude Code v2.1.242 or later. Without your own choice, the main conversation gets one hour only on a Claude subscription within the plan's included usage, and five minutes otherwise.